Capture and storage of screenshots and files happen in your own environment, not at Anthropic, when Claude drives a desktop through Claude Platform. This follows from the tool's client-side design, in which your application runs each call. The feature is eligible for zero data retention (ZDR), although Covered Models are subject to restrictions. These terms describe the computer use tool.